**Which parts of a strict tool's schema should I audit for PHI before sending it to Claude?**

Check four places in the `input_schema` of any tool marked `strict: true` on the Claude API:

- property names
- `enum` values
- `const` values
- `pattern` regular expressions

None of these may contain protected health information (PHI). A patient's name listed as an `enum` option breaks the rule, and so does one used as a property name, fixed with `const`, or written into a `pattern`. The broader rule is that PHI must not be in tool schema definitions at all, because compiled schemas are cached apart from messages and lack the PHI protections that prompts and responses receive. Strict tool use remains HIPAA eligible under that restriction.